A newly appointed administrator at a pharmaceutical startup is asked in a Monday meeting how many researchers have picked up Claude's science features and how many sessions they run. He has been clicking through settings pages without finding a number.

Analytics holds the answer. He opens Analytics from the user menu and selects the Claude Science tab, which shows adoption and session metrics for Claude Science. If he is already in settings, there is a shortcut: the Monitor usage link in Organization settings > Claude Science opens Analytics too. Use of the Claude Science plugin in Claude adds to the active member, session and skill counts, while other counts, such as messages, cover only the standalone Claude Science app, which has closed. Spend is found elsewhere, through the product filter on the Overview tab.